A monitoring dashboard for an application that uses Claude's web fetch tool may chart how many fetches each Messages API response involved. The API reports that figure itself, next to the `input_tokens` and `output_tokens` values in `usage`. It is nested one level deeper than those token counts, inside the `server_tool_use` object, which makes the full path `usage.server_tool_use.web_fetch_requests`.